AI Capabilities and Limitations, a Claude Academy course, describes its own material as durable. The reason it gives is that the four core properties of generative AI (Next Token Prediction, knowledge, working memory, and steerability) stay stable even as models improve. Boundaries shift over time, according to the course, but the properties remain the same.